**We built a new fact-gathering agent and want our existing Claude Managed Agents (beta) coordinator to start handing it work. What's the order of operations?**

Two steps, agent first:

1. Update the coordinator agent's `multiagent` field so its roster, the agents it can delegate to, includes the new one.
2. Start a session that references that coordinator.

The roster belongs to the agent, so there's no shortcut through `sessions.create()`, and adding the new agent to `tools[]` isn't the way either. Removing or swapping a worker follows the same sequence. Check one thing before the update: if the fact-gathering agent has its own `multiagent` field set, the update fails validation, since only the session's coordinator delegates.